**Q: After using sparse worktrees with Claude Code, I noticed `extensions.worktreeConfig` in my `.git/config`. What is it doing there, and will it stay forever?**

That entry is expected. Claude Code's `worktree.sparsePaths` setting relies on git sparse-checkout to write only selected directories into a worktree, and this requires git to enable `extensions.worktreeConfig` in the repository's shared `.git/config` for as long as a sparse worktree exists.

Cleanup depends on who put the entry there. If Claude Code added it, Claude Code takes it out once the last worktree has been removed. If the entry came from somewhere else, for instance it was already in your config, Claude Code does not remove it.